"I need some control over what happens between turns" is a common reason to consider hand-writing a Claude tool-calling loop, and often it is not a sufficient one. Automated looping in the SDKs pauses at a useful moment: your code receives the assistant message while the tools it requests have not yet executed. That per-iteration opening is part of the tool runner (beta), and it covers many needs. If the control you want is a person approving each call, build the manual agentic loop, which is the recommended approach there.